Yardi Matrix goes beyond property search, according to its listing in the Claude marketplace. The real estate plugin for Claude is said there to benchmark portfolios against their markets, to surface distressed assets and acquisition opportunities, and to generate what the listing calls "data-rich market intelligence reports." Analysts, investors and asset managers are its stated audience.